**`instruction_following` in skill-creator's `analysis.json`**

`instruction_following` is an object in `analysis.json`, the file produced by the post-hoc analyzer of the skill-creator plugin (anthropics/claude-plugins-official). It contains a `winner` entry and a `loser` entry. Each entry carries a numeric `score` and a list of `issues`. In the schema's sample, the winner scores 9 and the loser scores 6:

```json
"instruction_following": {
  "winner": {
    "score": 9,
    "issues": ["Minor: skipped optional logging step"]
  },
  "loser": {
    "score": 6,
    "issues": [
      "Did not use the skill's formatting template",
      "Invented own approach instead of following step 3"
    ]
  }
}
```